A release manager keeps losing time to things nobody told her about. A discussion stalls in Slack and goes unnoticed, a deploy finishes while she is in a meeting, and a choice only she can make sits unanswered.

Claude Tag, Anthropic's product for bringing Claude into Slack as @Claude, is built to act proactively. In Anthropic's words, "@Claude doesn't wait to be asked." It can surface the thread that went quiet, post when the deploy is live, and flag the decision that needs her call.

Tagging also runs in both directions. People tag @Claude to bring it into a conversation, and Claude can tag a person back when something needs a decision, which is how the release manager would hear about the choice waiting on her.